**One Console page for KMS key registration and the HIPAA card (Claude Platform on AWS)**

Registering an AWS KMS key on Claude Platform on AWS takes the Admin role and happens under **Encryption keys**, a section that is visible when the page's top dropdown menu is set to **Organization**. Admins of organizations with an active private offer find the **HIPAA compliance** card in the same place. Both belong to the Claude Console's Data retention page, located at `platform.claude.com/data-controls/retention`.